**Did Anthropic ship some new admin feature for companies running multiple Claude orgs? When, and is it generally available?**

The feature is called centralized management, and Anthropic announced on November 5, 2026 that it was available in beta. It had not reached general availability at that point. The Claude changelog entry filed it under IT and admins and listed Enterprise and API as the account types it applies to. Centralized management runs single sign-on, SCIM directory sync, domains and groups from the parent organization, which is the entity that represents a company across its Claude Enterprise and Claude Platform organizations. Its console is at admin.claude.com.